Competitive-brief, a skill in Anthropic's product-management plugin, gives Claude formatting instructions for the brief it writes: use tables for feature comparisons, give each part a clear header, and keep the strategic implications concise and actionable. The skill calls those implications the "so what" and describes them as the most valuable part of competitive analysis, adding "Do not skip this."